Bidders in an online auction chat expect fast answers, so the developer wraps a timer around the whole function that handles a test case. That function waits for a free worker, calls the Claude API, sleeps and tries again on errors, and finally renders the reply as HTML. The resulting "model latency" swings widely between runs.

The timer's boundaries are too wide. In an eval, the model-latency column covers the final successful request only. Four things stay out of it: client-side retries, backoff sleeps, local queueing behind a semaphore (the limiter that caps concurrent requests), and post-processing such as the HTML step. Including them makes whichever variant hit more transient errors look slower. The developer moves the timer to surround just the request that succeeded. Total wall-clock time can go in a separate column if it is useful.